**Making Claude Code remember project conventions every session**

A team that wants Claude to know its conventions, background context and standing instructions in each Claude Code conversation needs a place that loads automatically. That place is CLAUDE.md. Claude reads these files from the working directory and the directories above it, and it discovers nested ones below the working directory as it works with files there. Managed, user and project levels all exist. One limit applies to nested files: when a nested CLAUDE.md exceeds its per-file size limit, Claude receives only the start of it.